Hannah coordinates relocations for an engineering consultancy. An analyst is considering a move abroad and asks whether he would need permission to work there. The same morning, a new starter asks for a blank copy of a form, and a colleague wants a copy of one that was already handed in.

Three tools in the Deel plugin for Claude relate to these requests:

```
check_visa_requirement
download_employee_compliance_document_template
download_submitted_compliance_document
```

The analyst's question corresponds to `check_visa_requirement`. The blank form corresponds to `download_employee_compliance_document_template`, since a template is the unfilled version, and the completed one to `download_submitted_compliance_document`. The plugin connects Claude to a user's Deel account, and Deel's listing in the Claude marketplace says users take action on their global workforce in natural language. Hannah begins by choosing "Add to Claude" on that listing.